`client.beta.sessions.create` and `client.beta.sessions.events.send` are the Python SDK calls that start an outcome, a target result with a grading rubric, in Claude Managed Agents (beta). The first creates a session for an agent and environment that were created separately. The second delivers the `user.define_outcome` event. `RUBRIC` is a markdown string of criteria.

```python
session = client.beta.sessions.create(
    agent=agent.id,
    environment_id=environment.id,
    title="Financial analysis on Costco",
)

client.beta.sessions.events.send(
    session_id=session.id,
    events=[
        {
            "type": "user.define_outcome",
            "description": "Build a DCF model for Costco in .xlsx",
            "rubric": {"type": "text", "content": RUBRIC},
            "max_iterations": 5,
        }
    ],
)
```